**Briefing: the `returns` skill from load to hand-off**

*Where it sits.* The file `examples/support-desk/single_loop/skills/returns/SKILL.md` is part of anthropics/single-agent-loop-kit, a GitHub repository from Anthropic. It belongs to the repository's support desk example, built around the invented company Tamberwick Home. Within that example, `single_loop/` is the version in which the support agent runs as a single loop, as opposed to the router and six subagents in `app/`.

*What it covers.* The skill, named `returns`, gives the agent the return policy and the procedure for starting a return.

*When it loads.* According to its description, the skill should be loaded when a customer wants to return or send back an item. A customer who only asks whether a return is possible is also a reason to load it.

*How a return begins.* The agent's entry point is one tool, and the skill states the arrangement in these words: "Start a return with `start_return`. The tool checks the policy itself and refuses when an order does not qualify, so there is no separate eligibility step." An order that falls outside the policy is stopped by the tool's refusal, which means the agent does not first run its own check and then start the return.

*How it ends.* After the return has been created, the skill has the agent pass along the RMA id, the return's identifier, together with the label link. The skill ties this hand-off to the moment the return exists: "Once the return exists, give the customer the RMA id and the label link."